**Goods shipped in several lots: which framework does /claim-chart default to?**

U.C.C. § 2-612, the installment-contract provision. When a contract calls for goods to be delivered in separate lots, meaning multiple shipments or deliveries, the claim-chart skill in Anthropic's claude-for-legal repository tells Claude to default to § 2-612 framing, which the skill calls the governing regime for such contracts. The default comes with a check. Claude is to flag the choice for the signer in these words: "This is drafted as an installment contract under § 2-612 — confirm that characterization matches the contract's delivery structure." The person signing therefore has to verify that the contract really is structured around separate deliveries.